`client.messages.batches.cancel()` needs one argument, the `id` of the Claude Message Batch to stop. In the TypeScript SDK the awaited call gives back the batch, now showing `processing_status` `"canceling"`. Code that reads the batch's results accounts for canceled requests with a `"canceled"` case on `result.result.type`. Below, `client` is an `Anthropic` client and `messageBatch` is the batch returned at creation.

```typescript
const cancelled = await client.messages.batches.cancel(messageBatch.id);
console.log(`Status: ${cancelled.processing_status}`); // "canceling"
```